Tracing a family line on a genealogy site means many census lookups, so its Go backend lets executed code call the record tool. The first response from the Claude API has arrived with a lookup still waiting, and the developer is unsure what to send back.

This is the normal flow of programmatic tool calling, where a tool's `AllowedCallers` includes `"code_execution_20260120"` and `CodeExecutionTool20260120Param` is declared beside it. In the Go SDK the pending call is a `ToolUseBlock` in the response. The backend runs the lookup and then builds the next request under two rules.

First, pass the container id, or the API rejects the request:

```go
Container: anthropic.MessageCreateParamsContainerUnion{
    OfString: anthropic.String(response.Container.ID),
},
```

Second, the user message in that request must hold `tool_result` blocks and nothing else. The whole exchange runs without a beta namespace or header.